Installs of community legal skills are gated by a file named `allowlist.yaml` and recorded in an install log. Alongside these sits a practice profile covering trusted sources, update preferences and deployment context. Setup stores the profile and preferences as plain text, which is read on every use and remains open to later changes. Keeping this set of records is the work of `legal-builder-hub`, the skill-discovery plugin in Anthropic's claude-for-legal repository.